`output_format={...}` with a raw dict or TypedDict is unsupported in version 1.x of the `anthropic` Python SDK. `beta.messages.create()`, `beta.messages.count_tokens()` and batch params have no such parameter any more. `messages.stream()`, `messages.count_tokens()` and `beta.messages.stream()` used to accept a dict and now raise `TypeError` for one. The schema for Claude's structured output moves to `output_config`, under its `"format"` key. In this failing call, `Order` is a Pydantic model.

```python
# TypeError on 1.x
client.messages.stream(..., output_format={"type": "json_schema", "schema": Order.model_json_schema()})
```